Supporting SSE streams and server-side state was operationally complex enough that many remote Model Context Protocol (MCP) servers and server-hosted clients had very low or blocked adoption of Elicitation, Sampling and ListRoots, features in which the server sends a request to the client. That weak adoption was the justification for accepting breaking changes in a proposal created on 2026-02-03, the one numbered SEP-2322 and titled Multi Round-Trip Requests.